The session header in Claude Code can show an effort level, with wording such as "with low effort". That value reflects either your own effort setting or the default for the model in use. Effort is the setting that trades token spend against capability. After you change the level, the footer shows the new one for a short time, but Claude may still be working at the previous level when it appears.